A developer building a recipe-planning assistant keeps its agent definitions as files in a repository. On her laptop, the `ant` CLI command `ant apply` prints a plan of the Claude API resources it will create or update and waits for her approval. In her build pipeline, the same command prints the plan and stops with this message:

```text
cannot ask for confirmation without a terminal; re-run with --yes to apply, or --dry-run to see the plan only
```

A CI job has no terminal, so nobody can answer the prompt. The `--yes` flag applies without asking for confirmation, and it is required to apply when no terminal exists. Her post-merge job on the default branch should run:

```bash
ant apply --yes .
```

To see the plan and change nothing, she passes `--dry-run` instead. `ant apply` requires CLI version 1.30.0 or later.